**How do I open the panel with all my tabs in Claude Docs without touching the mouse?**

Press Escape first, which takes you out of the text, and then press Return (Enter on Windows) on the doc tabs button. Doc tabs are the tabs inside a doc, named that way so they aren't confused with the Tab key. If focus doesn't land on a doc tab once the list opens, press Tab until you reach the list.

One case works differently. When Claude Docs already shows the list of doc tabs beside the text, the doc tabs button doesn't open it. Press Tab from the doc's toolbar to get to it instead.